**Q: Someone upgraded our eval runner between rounds while we were tuning a Claude app. Same cases, same grader, so the scores still line up?**

Not necessarily. If the harness or the serving platform changes execution semantics mid-run, such as environment reuse, batching or defaults, the rounds of a hill-climbing loop (change the app, rerun the eval, repeat) stop being comparable. There are two defenses. Pin the runner and its dependencies for the whole loop. Then verify the semantics you depend on from run artifacts instead of assuming them. If your eval relies on one environment per case, for example, confirm from what the runs produced that each case really got its own.